# Cloud Providers Compared: Model Settings in Claude Code 2.1.332

Claude Code accepts model aliases such as `sonnet` and `opus`, short names that point to a particular model version. Release 2.1.332 repointed them differently by provider.

| Provider | `sonnet` alias | Other model changes |
|---|---|---|
| Google Cloud's Agent Platform | Changed to Sonnet 5.5 | New region variable, described below |
| Microsoft Foundry | Changed to Sonnet 5.5 | `opus` changed to Opus 5.5; default model became Sonnet 5.5 |
| Amazon Bedrock | Stayed at Sonnet 4.5 | |

**Foundry.** Because of the new default, users had to deploy `claude-sonnet-5-5` or set `ANTHROPIC_DEFAULT_SONNET_MODEL` to a model they had deployed. Claude Sonnet 4, Opus 4 and Opus 4.1 began to count as retired there. Step-downs to older models stop above those three, and pinning one produces a warning that it was retired.

**Agent Platform.** Requests through `sonnet`, along with background requests, began reading `VERTEX_REGION_CLAUDE_5_5_SONNET`. Where only the `4_5` variable is set, they go to `CLOUD_ML_REGION` or `us-east5`.

**Starting mode.** Three platforms shared one change: Bedrock Mantle, Agent Platform and Foundry. Terminal and VS Code sessions moved to Sonnet 5 or 5.5 on them start in auto mode if no mode is set. Setting `disableAutoMode` to `"disable"` stops that.

**Unavailable defaults.** Before 2.1.332, `--model default` or a Default pick stopped with an error when the model wasn't available. The release made both move to an older model instead. In auto mode the choice is narrower, since the move goes only to a model that auto mode accepts.